**Q: Our integration needs to set up teams in Zoom Contact Center and keep them current. Which endpoints handle the team records themselves?**

Use `/contact_center/teams` for the collection and `/contact_center/teams/{teamId}` for one team. According to the Zoom Contact Center API inventory in the Zoom plugin of Anthropic's knowledge-work-plugins repository, GET on the collection lists teams (operation ID `listTeams`) and POST creates a team (`CreateTeam`).

For an existing team, put its ID in `{teamId}`. GET reads the team (`getTeamDetail`), PATCH updates it (`Updateateam`) and DELETE removes it (`deleteTeam`). These five operations belong to the Teams tag, which has 14 operations in total, and the paths are relative to `https://api.zoom.us/v2`.